A platform engineer at a video game studio scripts the connection between the studio's Amazon S3 bucket and its Claude workspaces. The script worked when she began. Returning to it later with the same credential, she gets a 401 error.

The likely cause is the credential's age. She is using the Admin API to set up customer-owned storage for Enterprise Frontier Safeguards, a beta in which a workspace's Sealed Safety Data is kept in a bucket in the customer's cloud account. Each of these setup requests requires an access token carrying the `org:admin` scope, and the account behind the token must hold the admin role. Such tokens are short-lived, and a 401 response is the cue to obtain a new one.

She fetches a fresh `org:admin` token, puts it in `ANTHROPIC_AUTH_TOKEN`, and reruns the script.